**Migration checklist from an older Claude model to Claude Opus 4.8: anything in the request body that would get the call rejected outright?**

Check the sampling parameters. At the May 28, 2026 launch, setting `temperature`, `top_p`, or `top_k` to a non-default value returned a 400 error on Claude Opus 4.8. One such value among the three was enough to fail the request, so code had to leave all of them at their defaults.

The rule was not new with this model. Claude Opus 4.7 rejected non-default values for the same three parameters, so code already working on Claude Opus 4.7 would not have been setting them.